The head of a call center for a regional airline keeps hearing the same complaint: people sit on hold too long. Before asking for budget, he wants a published before-and-after figure from another business that sells time-bound purchases. Anthropic's case study on StubHub, the live event ticket marketplace, gives one. It reports that StubHub's customer wait times fell from over 20 minutes to near-instant responses after StubHub began using Claude for customer support. The change came through an AI virtual assistant built on Claude, which takes on issues such as order tracking and ticket access from start to finish. When he cites the number, he should label it as StubHub's result as reported in Anthropic's case study, with a starting point of more than 20 minutes.